**Can someone give me the trade-offs of push versus pull for a Claude ticket router? I have to present them tomorrow.**

Pull-based integration, where your code fetches the latest tickets on a schedule, is the easier one to implement. Its cost is sensitivity to frequency: pulling too often might make unnecessary calls to the support ticket system, and pulling too rarely might be overly slow.

Push-based integration, where the support ticket system sends a webhook event to your routing service, is the more web-scalable one. Its cost is that you must expose a public endpoint.

Add two notes to your slide. The Claude routing script must be wrapped in a service either way, and the choice depends on which APIs your ticketing system provides.